Less than 1% is what time in the standard cloud sandbox added to the cost of Anthropic's August 2026 chart-reading runs on Claude Managed Agents. That share is not part of the per-chart prices Anthropic reports. A developer reading those prices should treat them as excluding sandbox time. The benchmark in question is Chartography, the 100-question set from Surge AI.